To make clear what intellectual property license comes with work contributed by any person or entity, Anthropic requires a signed agreement on file from every Contributor. Signing leaves Contributors' rights to use their own Contributions for other purposes unchanged, and the document describes itself as protection for the Contributor, for Anthropic and for Anthropic's users. These statements open the Contributor License Agreement (CLA), version 2.2, of the Claude for Financial Advisors project.